**"Are you human?" check during a task. What happens?**

From version 20.3155.0 of Claude Desktop on third-party (3P), Claude can put a CAPTCHA card in the task when a site asks whether the user is human. The card tells you which site is asking and gives you two buttons. Selecting **Go to the page** lets you complete the check yourself. Selecting **Dismiss** tells Claude to leave the check alone. The **Let Claude try** option for CAPTCHAs is not available in Claude Desktop on 3P, so either you handle the check or it is left alone.